# Annotated run: copying a web page heading into a document

The notes below follow an illustrative session with Claude's computer use toolset, `computer_toolset_20260801`. The user asks Claude to read a heading in a browser and type it into a document.

**Turn 1: `screenshot`.** Claude's request says only that it wants an image of the screen. Requests of this kind are abstract, much like "take screenshot" or "move mouse". A tool implementation, the integration code in the environment, converts the request into a real operation. The image comes from the virtual X11 display server that Xvfb provides. It shows a lightweight Linux desktop with windows managed by Mutter and a Tint2 panel.

**Turn 2: `left_click`, `screenshot`.** Two `tool_use` blocks in one response make a batch action, and the application runs them in order. The click opens Firefox, one of the preinstalled applications, and the screenshot shows Claude the page.

**Turn 3: `left_click`, `type`.** Claude switches to LibreOffice, which is also preinstalled alongside text editors and file managers, and enters the heading. The tool implementations turn both requests into mouse and keyboard operations. This batch contains no screenshot, so two short `OK` results would leave Claude without a view of the document.

The developer has two ways to close that gap:

- Prompt Claude to finish every batch with a screenshot.
- Have the application take a screenshot itself and attach it as an extra `image` block on the last result of the batch, without waiting for Claude to ask.

In this session the application uses the second option, so the result for `type` holds the text `OK` and an image of the edited document.

**Turn 4: text only.** Claude replies without a tool request, and the run ends.